**Aren't the two `Tools` properties the same type?**

*I always took it that `MessageCountTokensParams` mirrors `MessageCreateParams` field for field in the Claude C# SDK, so copying `Tools` from one to the other should just work. If I'm wrong, will I only learn about it at runtime?*

They differ, and you will learn about it at build time. On `MessageCreateParams`, used for creating messages, `Tools` is built on the `ToolUnion` union type. On `MessageCountTokensParams`, which `client.Messages.CountTokens` takes, `Tools` uses a separate union called `MessageCountTokensTool`.

| Parameter class | Union behind `Tools` |
|---|---|
| `MessageCreateParams` | `ToolUnion` |
| `MessageCountTokensParams` | `MessageCountTokensTool` |

Where the difference affects your code, the C# compiler reports the mismatch, so there is no need to audit call sites by hand. A counting request that passes only `Model` and `Messages` never touches either union.